Whether a person has to take part, and where, separates Zoom's four OAuth flows. If the user authorizes in a browser, the flow is User OAuth. If the user authorizes on a separate device, it is Device Flow. When nobody needs to interact at all, the flow is either Server-to-Server (S2S) OAuth or the Chatbot flow. The Zoom plugin's OAuth flows guide, kept in Anthropic's knowledge-work-plugins repository, records this split in its comparison table.